Farah inherited an older integration that shows Claude's reply word by word, and she is moving it to a newer endpoint. Her code appends everything it receives to one string, and she wonders whether that still holds. She is going from Text Completions streaming to streaming on the Claude Messages API, and the two formats differ. A reference answer in the evaluation set of the Claude Cookbook guide "Retrieval augmented generation" (July 2, 2024) puts the difference this way: a Messages streaming response can contain multiple content blocks, and those blocks can be of varying types. That makes Messages streaming more complex than Text Completions streaming. Farah's handler should keep track of separate content blocks and check each one's type instead of assuming a single run of text.